Estimating capability will narrow the candidates for an advisor model, but it cannot confirm a pair. A developer whose task runs on Claude Sonnet 5.6, for instance, will find that `claude-opus-4-8` is absent from that model's supported advisors while `claude-opus-5` is present. In the beta advisor tool on the Claude API, the executor (the working model) has a list of supported advisor models, and that list is what decides. Behind the lists sits a general principle: the advisor should be no less capable than the executor, and also no less capable than Claude Sonnet 4.6.